**Q: I'm new to this and writing an MCP client. Does the move away from sessions add work on my side?**

It removes work. Under SEP-2567 (Sessionless MCP via Explicit State Handles, created 2026-03-11), Model Context Protocol clients become simpler. A client no longer tracks session identifiers or resends them, and it no longer has to determine whether a given server is stateful. State that spans calls is carried instead by handles, which are IDs that a server returns in tool results and the model passes back as tool arguments.

Caching list endpoints such as `tools/list` also becomes safe. This applies to the sessionless protocol version; servers that have not yet migrated stay on the older version, which still has sessions.